Tomás leads an internal knowledge-base project and worries that automated grading will wave through half-answers. His example: a question has two required parts, and the bot answers one of them fluently. The end-to-end evaluation in the Claude Cookbook's retrieval augmented generation (RAG) guide, dated July 2, 2024, shows how a judge model handled that case.

With Claude 3.5 Sonnet as judge in the recorded run, a Generated Answer was marked incorrect when it left out a critical piece of the reference Correct Answer. One question concerned two ways to specify API parameters. The answer covered adding arguments such as `max_tokens` after the prompt and model, but omitted passing `api_key` for a specific cell, and it received `<is_correct>false</is_correct>`. Tomás should write every required part into his reference answers, since the judge compares against them.